An airline's crew-scheduling team wants a button that emails a new dispatcher a link to join the company's Claude organization. The airline's central sign-on service already creates Claude accounts by itself, but the team would like a shortcut.

That shortcut can't be built on the Admin API. The endpoint for invitations is `POST /v1/organizations/invites`, and a Claude Enterprise organization cannot create invites through it when its identity provider provisions users automatically. An identity provider is the system that manages company logins, and the restriction covers both forms of automatic provisioning: JIT and SCIM.

The limit depends on how the organization provisions its users, so an Enterprise Admin API key with `write:members` doesn't lift it. The airline's dispatchers arrive through the identity provider's provisioning, and a developer planning an invite feature should first check whether JIT or SCIM is in use.